**Q: I keep seeing strings like `compact-2026-09-04` mentioned for the Claude API. What is a beta header actually for?**

A beta header unlocks experimental features and new model capabilities that have not yet become part of the standard API. Including one lets you use such a feature during its beta period.

The value `compact-2026-09-04` is the one for on-demand compaction, a beta feature on select models that has Claude summarize a conversation when your application chooses. You send the header along with `"compaction": {"type": "summarize"}` in a Messages API request and receive a signed `compaction` block holding the summary. Later requests that include that block need the same header.